A startup founder who handles the company's numbers himself is unsure how to phrase requests to an agent working on his Rill business intelligence project. The Rill plugin's listing in the Claude marketplace suggests four example prompts. For defining figures: "Create a metrics view for my orders table with revenue and customer count measures". For a summary page: "Build a canvas dashboard summarizing sales by region". For loading data: "Add an incremental model that ingests data from S3". For understanding a dataset: "Profile the columns in my events model and suggest dimensions". Prompts like these invoke the plugin's skills directly, which otherwise load automatically during work on Rill project files. Data profiling comes through the plugin's MCP integration, which requires a running Rill Developer server on localhost:9009.